Ingrid is a vice president at a small buyout fund with no dedicated operations staff. She finds targets, filters them, keeps the diligence to-do list, writes the paper for the investment committee, and chases monthly numbers from companies the fund already owns. Each task lives in a different spreadsheet.

The private equity plugin in Anthropic's financial services set for Cowork addresses each stage. It sources and screens deals, runs due diligence checklists, drafts IC (investment committee) memos, and monitors portfolio company KPIs. To get it, Ingrid adds `https://github.com/anthropics/financial-services` as a Cowork marketplace. She installs the financial analysis core plugin first, since it supplies shared tools and data connectors, and then installs private equity. Before the fund relies on any AI-generated financial analysis for a decision, a qualified professional should review it.